**Max page size for listing organizations in the Compliance API? Can I ask for 5000 at once?**

No, 1000 is the ceiling. On `GET /v1/compliance/organizations` in Anthropic's Compliance API, the optional `limit` query parameter sets the maximum number of results, and its allowed range is 1 to 1000. The default is also 1000, so leaving `limit` out already gives you the largest page. Set it only when you want smaller pages:

```bash
curl "https://api.anthropic.com/v1/compliance/organizations?limit=100" \
    -H 'anthropic-version: 2026-10-21' \
    -H "Authorization: Bearer $ANTHROPIC_COMPLIANCE_API_KEY"
```

If the parent has more organizations than fit in one response, fetch the rest by passing the response's `next_page` token as the `page` parameter.